Priya, a chief operating officer at an apparel company, is comparing support vendors. Several offer an older ticket queue with an automated assistant added on top, and she asks her analyst whether any vendor claims to be built differently from the start.

The analyst points to Richpanel's listing in the Claude marketplace, Richpanel AI. There Richpanel presents itself as "a new way to run support: a team of AI agents plus the helpdesk they work in, in place of a legacy ticketing system with AI bolted on." The distinction Richpanel draws is that the AI agents and the helpdesk come as one product, where older systems attach AI to existing ticketing software. Richpanel also calls itself one of the fastest-growing choices for AI customer support. Both statements are Richpanel's own positioning, so Priya records them in her comparison as vendor claims.